# Troubleshooting: An MCP Feature Was Removed and No Warning Appeared

**Symptom.** A Model Context Protocol (MCP) client or server relied on a specification feature, and the team learned of its removal without ever seeing it marked Deprecated.

**Background.** SEP-2596 (Final, Process type, created 2026-04-17) requires a feature to stay Deprecated for at least twelve months before removal, unless that floor is shortened for a security risk. It also acknowledged two ways the notice can be missed.

**Cause 1: no official SDK.** The warning is delivered by official SDKs, under the obligations SEP-2596 places on Tier 1 SDKs as ranked by SEP-1730. An implementation written without one has the changelog as its notice, and a team that does not read it is not warned. SEP-2596 gives no reason to expect a deprecation flag in responses: it defined no wire-level signal. The `_meta` deprecation field it compares to the Kubernetes `Warning` header is a hypothetical example that would require a separate Standards Track change.

*Fix:* read the specification changelog for each revision, or adopt an official SDK.

**Cause 2: an SDK update that spanned the whole window.** When a Tier 1 SDK handles only the newest revision, one update can carry a consumer from before the deprecation to after the removal, with the Deprecated marker never shown. SEP-2596 suggested making Tier 1 SDKs support all revisions released as Current over a trailing period of at least twelve months, but it listed this as an open item for a SEP-1730 amendment rather than a requirement.

*Fix:* review the changelog for every revision crossed before a large SDK upgrade, and check the current specification for rules added after SEP-2596.